You have hundreds of documents that need review, and one conversation cannot carry the whole job. An agent in Claude Managed Agents can respond by writing a program for the task you described. That program launches other agents, takes in what each of them returns, and merges everything into combined results. Such a program is a workflow, and the beta capability that lets an agent write one and start running it is dynamic workflows.